**Q: If I add a warm-up to an MCP Inspector load test, does it eat into my duration? Also, it got refused when I tried it with steps.**

It doesn't eat into the duration. `--load-warmup <sec>` runs that long first, over the same connections, and those calls are left out of every figure. `--load-duration` and `--load-requests` bound only the measured part, and the summary's `warmup` block reports what the warm-up ran.

```bash
mcp-inspector --cli <server> --method tools/call --tool-name search \
  --tool-arg query=mcp --load --load-warmup 5 --load-duration 30
```

If the warm-up stops early, the run ends there and nothing is measured. The refusal is intended: the flag can't be combined with `--load-steps` or `--load-ramp`, because the first stage already serves as the warm-up.